**Q: I've got a working Claude Code skill, but I'd like it to run off on its own in a subagent. Which setting does that, and can I choose the kind of agent?**

Two fields in the YAML frontmatter at the top of `SKILL.md` handle this. Setting `context: fork` runs the skill in an isolated subagent. The `agent` field then chooses which agent type is used when the skill is forked, and the skills reference of the claude-automation-recommender skill uses `Explore` as its example value:

```yaml
---
name: skill-name
description: What this skill does and when to use it
context: fork
agent: Explore
---
```

In short, `context` decides whether the skill is forked, and `agent` names the agent type for that fork.